**Destroying `anthropic_federation_rule_workspace`**

`anthropic_federation_rule_workspace` is an organization resource in the Anthropic Terraform provider that concerns a federation rule in one workspace. `terraform destroy` on it disables the rule in that workspace. One setting overrides the result: a rule with `applies_to_all_workspaces` set to `true` stays enabled in the workspace after the destroy. Destroying `anthropic_federation_rule`, a separate resource, archives the rule permanently.